The seo-ai-visibility skill's content rewrite guide, from Anthropic's small-business plugin, says a location page (a page about one town a business serves) earns its existence with something true and specific to that place. Examples it names are the buildings served there, the response time from the shop, a local job, or a permit or code particular to the town. When nothing specific can be said, the town goes on the main service-area page, which the guide calls a better outcome than a thin page.